Three hundred developers at a hospital scheduling software vendor use Claude Code, and the first report an intern pulled came back with `"has_more": true` at the bottom. That flag from the Claude Code Analytics API means more records remain for the requested day.

The response also carries `next_page`, an opaque token. Send it back unchanged as the `page` query parameter, with the same date, and repeat for as long as `has_more` stays `true`:

```bash
curl "https://api.anthropic.com/v1/organizations/usage_report/claude_code?\
starting_at=2025-09-08&\
page=page_MjAyNS0wNS0xNFQwMDowMDowMFo=" \
  -H "anthropic-version: 2026-10-21" \
  -H "x-api-key: $ANTHROPIC_ADMIN_KEY"
```

Stop when `has_more` is `false`. A day that fits on one page, as in the documented example, ends like this:

```json
"has_more": false,
"next_page": null
```

The endpoint belongs to the Admin API, so the request needs Admin API credentials. A key scoped to a single workspace won't work.